Yusuf runs engineering at a software vendor whose product serves many customer organizations. He needs a server that collects telemetry from the product's Zoom-powered video, and a layer that keeps track of which customer each token belongs to.

The `rivet-sdk` skill in the partner-built Zoom plugin for Claude lists two matching scenarios for Zoom Rivet, the Node.js server framework for Zoom integrations. One is a Video SDK telemetry backend that uses the `videosdk` module's event stream together with its API surfaces. The other is an ISV orchestration layer with tenant-aware token storage and per-module webhooks. Further detail on both is in the skill's `scenarios/high-level-scenarios.md` file. For Video SDK API-specific behavior, the skill chains to the plugin's `video-sdk` skill, and its reference samples include https://github.com/zoom/isv-rivet-starter.